**Does a longer-lived Claude cache need a different type?**

Extending a Claude API prompt cache from the 5-minute default to a full hour involves no new cache type. The value `"ephemeral"` stays where it is, and a second key holding the string `"1h"` is added beside it. Code that is content with five minutes can skip that key altogether. The key is `ttl` (time-to-live), and it lives inside `cache_control`, as in this Python system block:

```python
system = [{
    "type": "text",
    "text": "You are an expert on this large document...",
    "cache_control": {"type": "ephemeral", "ttl": "1h"}
}]
```